A paid Claude user with usage credits enabled might think access has ended because a limit notice is still visible right as the plan allowance runs out. Nothing has been cut off: requests have moved to pay-as-you-go usage credits. What remains on screen is the earlier warning about approaching the limit, which has not yet updated. After the next request goes through, "Now using credits" takes its place.